Step 1, Inventory, of Single-system mode in the `modernize-assess` command (code-modernization plugin for Claude Code) runs two `scc` commands, the second of which lists the most complex files:

```
scc legacy/$system
scc --by-file -s complexity legacy/$system | head -25
```

The COCOMO figure that scc reports serves only as a relative scale index. Claude ignores scc's "Estimated Schedule Effort" and dollar lines; according to the command, they project a human-team timeline and budget, which are invalid for agentic modernization.